# Worked example: a run of `make demo` in openshell-policy

An operator has set up the `openshell-policy/` demo from anthropics/claude-quickstarts, where Managed Agents sessions run in NVIDIA OpenShell sandboxes and each policy must prove inside a signed boundary called the ceiling. She has run `make openshell-settings`, which leaves the gateway with proposals on and auto-approval off, and `make image`. The dispatcher's output ends with `polling env=env_...`, and `make reviewer` is waiting in a second terminal.

Before the demo she runs the optional `make enforce-check`, which needs no API access. It creates one throwaway sandbox, makes four requests, and looks in the gateway's own log for the four decisions that a proof predicts. All four appear. Had one been missing, either the gateway was not enforcing what the prover proved or the host's egress was intercepting TLS. The next step would have been `CHECK_URL=http://...` with a plain-HTTP host, and a second failure would have meant not trusting proofs on that OpenShell version.

Her first `make demo` stops at `no audit log for sesn_...`. The third terminal, `make audit`, was never started; the same message appears when it runs against another gateway. She starts it and tries again.

This time example.com is approved and then promoted. The request for api.github.com is rejected as `outside_ceiling`, which is the demo working. That rejection comes twice at most, because the breaker stops a session at three. A second session needs no proposal, and a shrink dry run ends the sequence. `make status` and `state/ledger.jsonl` show every decision, including expected `gateway_draft` entries that are rejected unread and do not count toward the breaker.

Proposals worked because `hello` is the only profile with `profiles.<name>.proposals` on in `agentpolicy.yaml`. Under an unlisted profile, where it is off by default, each would have been rejected with `proposals_disabled`.